**Security review asked me to list what Anthropic provides against prompt injection in Claude's browser use tool, versus what we own. What goes in each column?**

Anthropic's column has two entries. The model is trained to resist prompt injection (page text written to hijack the task), and classifiers automatically scan what the browser returns, such as page text or screenshots, to flag likely attempts.

Your column holds the rest: isolating the browser and the executor (your code that runs Claude's calls), a domain allowlist, URL scheme checks in `navigate`, and human confirmation of consequential actions. These stay important with the classifiers running, because Claude, on supported models such as `claude-opus-5-6` and `claude-sonnet-5-6`, sometimes still follows instructions in a page that conflict with yours.